**Freezing versus erasing a finished Managed Agents session**

When work in a Claude Managed Agents session is over, there are two ways to retire it. To keep the session readable while blocking further changes, accept that it will stay read-only with no way back; that operation is Archive. To get rid of everything for good, including the session itself, the event history, the container in which its tools ran, and the checkpoints, the operation is Delete.